The command below re-runs the cold-start interview of the Legal Builder Hub plugin in Anthropic's claude-for-legal GitHub repository:

```
/legal-builder-hub:cold-start-interview --redo
```

The interview asks about practice type, industry, team size, and tooling comfort. Running it again with `--redo` is one of two ways to update the practice profile when a user's work shifts. The other is to edit the profile file, `~/.claude/plugins/config/claude-for-legal/legal-builder-hub/CLAUDE.md`, directly.